**`suppressOriginalPrompt` in `UserPromptExpansion` hook output**

`suppressOriginalPrompt` is a field of hook output in the Claude Agent SDK for TypeScript. `UserPromptSubmit` hooks already had it, and version 0.3.238 added it to the output of `UserPromptExpansion` hooks so that the two hook events match. A `UserPromptExpansion` hook that uses the field therefore depends on version 0.3.238 or later of the TypeScript SDK.